**Decision guide: does your work match what Mem is suggested for?**

Mem is an AI notebook that can be added to Claude from the Claude Marketplace. Its listing names seven uses, and checking your work against them is a quick way to judge fit.

If you attend meetings and need the outcomes, the listing suggests Mem for synthesizing meeting notes and pulling action items from them. If you track work, it names task management and prioritization, and one of its example prompts reads: "List all open tasks from this week's notes and add to my to-do list."

For investigation, the listing names deep research, with the sample request "Search my notes for pricing strategy and validate our thinking with research." For writing, it names content development.

If your aim is to build up stored knowledge, the listing points to personal knowledge management (PKM) and knowledge repository building. Its example here is "Create a note from this chat and add it to our GTM collection." A collection in Mem is something notes can be added to and removed from, and the integration gives Claude seven collection tools: list_collections, create_collection, search_collections, get_collection, delete_collection, add_note_to_collection, and remove_note_from_collection.